`auto_raise` is a nullable field of `BetaSpendSummary`, the per-member effective-limit row in the Claude API's beta organization API. It holds the automatic raise of the spend limit that `spend_limit_id` identifies, as a `BetaSpendLimitAutoRaise`. The value is `null` unless two conditions both hold: the row's `source` is the member's own per-user limit, of type `user`, and that limit has an automatic raise.